**Adding turns without touching old ones**

Code that sends thinking blocks back to Claude Haiku 5.5 should grow `messages` at the end and leave the rest of the earlier request alone. Correcting a typo in a past message counts as a change, and so does altering `system` or `tools` between requests. Each of these makes later thinking blocks (the model's reasoning content) invalid, since a block holds only while everything before it is unchanged. This practice is called keeping the conversation append-only.